An on-call engineer for a ticketing marketplace is paged because a scheduled agent is changing event listings it should have left alone. The team has no written procedure for shutting it down.

For Claude Managed Agents (beta), the steps are:

1. Send the `user.interrupt` event by itself to stop the model response.
2. Because the agent is scheduled, pause its deployment so no new scheduled run starts. Archive the deployment to end the schedule permanently.
3. Rotate any key that might be exposed, at the service that issued it.
4. If workflow runs are open, send a `user.message` asking the agent to stop them, since an interrupt ends no run.
5. Wait for `idle`, because a running session cannot be archived or deleted.
6. Archive the session to keep its history, and delete it when the history is no longer needed.

Listings already changed stay changed.